**Daily bookends in Claude Cowork**

Claude Academy describes a use case called "Daily bookends" that puts Claude Cowork at both ends of the workday. In the morning Claude produces a one-page briefing, and in the evening it writes a wrap that closes the day out. The use case is listed as taking about 10 minutes.

The starting point is the Productivity plugin for Claude Cowork, which bundles skills for inbox sweeps, daily rundowns, meeting prep and decision logs. Two of those skills, invoked as the commands `/start` and `/update`, form the bookends. They arrive already structured to read a person's calendar and channels and to rank what matters.

- **`/start`** opens the day. It reads the calendar, the inbox and the channels, then writes a start-of-day briefing that fits on one page.
- **`/update`** closes the day. It logs what landed, logs what slipped, and queues the opener for tomorrow.

The two runs work as a chain. The evening wrap feeds the briefing for the following morning, so an item that slipped on Tuesday is carried over into Wednesday's briefing instead of being dropped. Each run also reads the file that yesterday's runs wrote, which means that the context compounds from day to day and the user does not have to explain the situation again every morning. Earlier runs supply the background, and the user only asks for the next briefing or wrap.